A developer building an infrastructure-troubleshooting agent on the Claude API notices that a session twice as long costs far more than twice as much. She starts drafting a plan to downgrade the model.

The pattern comes from how agentic tasks are sent. By default, every turn resends the whole growing conversation: the system prompt, the tool definitions and every prior turn. A 40-turn task sends its first turn 40 times, so task cost grows with roughly the square of the turn count.

Prompt caching targets this repeated material by billing it at a lower cache-read rate, and it should be turned on before any other cost lever. In Anthropic's measurements it was usually the largest lever. It also cuts spend without lowering output quality, whereas changing models exchanges cost for intelligence. For the troubleshooting agent, the order is to enable caching, look at the new cost per session, and then revisit the downgrade.